Marcus owns a neighborhood bakery and handles its social accounts himself. He would like to line up next week's posts in advance, and he is behind on answering people who write under his photos. He assumed a marketing analytics tool would only show him charts.

The Supermetrics Ads & Marketing Analytics plugin in the Claude marketplace lists more than reporting. Its description includes "Social media scheduling and posting: schedule social posts, reply to comments." Those two functions match the two tasks Marcus has: queuing posts ahead of time and responding to commenters.

The same listing names organic social, meaning unpaid social activity, among the areas it covers, next to paid social, PPC and SEO. It also sets a general condition for the plugin: analysis is read-only, and changes need the user's OK.